**Q: Which slash commands could I start typing in the Claude Code VS Code extension with 2.1.280?**

Claude Code 2.1.280 added six:

- `/status` opens a Status dialog with the session's version, account, model and server details.
- `/sandbox` opens a dialog for the sandbox mode, the unsandboxed fallback and excluded commands.
- `/chrome` opens the Claude in Chrome dialog.
- `/export` copies or saves the conversation as plain text.
- `/skills` opens the Slash commands dialog, which shows each skill's source, token estimate and on/off state. A click changes the state.
- `/plan` switches to plan mode, sends a first planning prompt, or shows the session's plan.

The Sandbox and Claude in Chrome dialogs also open from the panel menu.